While building an internal Claude plugin for his company, a platform engineer used the Zoom plugin in anthropics/knowledge-work-plugins as a model. He noticed a checklist file in the folder for Zoom's Windows video skill and wondered whether it was a mandatory part of a skill.

It is not. In the Zoom plugin's Video SDK Windows skill, the entrypoint of the skill is `SKILL.md`. The file `RUNBOOK.md`, which holds the 5-Minute Preflight Runbook, describes itself as "an operational convention (recommended), not a required skill file." The two files have different jobs. `SKILL.md` is where the skill begins, while the runbook is a recommended list of checks to run before deep debugging of a Zoom Video SDK integration on Windows. He can copy the runbook habit if he finds it useful, knowing that the Zoom plugin treats it as optional.